# Troubleshooting self-hosted runners on Kubernetes under the Agent Proxy egress rule

These entries cover Claude Code self-hosted runners whose traffic is limited to the self-hosted Agent Proxy (public beta) by the `claude-runner-egress` NetworkPolicy.

## The init container fails and the runner doesn't start

The `wait-for-egress-rule` init container exists because some network plugins apply a policy slightly after pod start. It runs this loop under `timeout 60`:

```bash
connects() { timeout 2 bash -c 'exec 3<>"/dev/tcp/$0/$1"' "$1" "$2" 2>/dev/null; }
passes=0
until [ "$passes" -ge 3 ]; do
  if ! connects "${KUBERNETES_SERVICE_HOST:?}" "${KUBERNETES_SERVICE_PORT:?}" &&
    ! connects 1.1.1.1 443 && ! connects 169.254.169.254 80 &&
    connects <proxy-host> 8443
  then passes=$((passes + 1)); else passes=0; fi
  sleep 1
done
```

One failed round resets the count, and the container fails if three passes in a row take over 60 seconds. Check whether one of the three outside addresses still accepts connections, or whether the proxy isn't answering on 8443.

## The hook prints `egress policy check failed or timed out`

With on-demand runners, the `spawn-runner` hook should start a runner only while the rule is in place. This line exits with a retryable status otherwise:

```bash
timeout 10 kubectl -n claude-runners get networkpolicy claude-runner-egress >/dev/null || { echo 'egress policy check failed or timed out' >&2; exit 1; }
```

Confirm that the policy exists and that the orchestrator's account has `get` on `networkpolicies` in the runners' namespace.

## `kubectl` in the hook connects to `localhost:8080`

Look for `--request-timeout`. In a pod without a kubeconfig file, it makes commands ignore the pod's service account. Drop it, start the commands with `timeout`, and map exit status 124 to exit 1 so the session retries.

## Direct API connections remain after closing access

Closing direct Anthropic API access means deleting the `claude-runner-direct-api` policy and removing the `direct-api` label and `api.anthropic.com` hosts entry from the pod template. Established connections can outlast that. Replace the runners the policy covered to end them.